About 3.5x the cost bought about 2.7x the score, a gain of 19 points, in one of Anthropic's examples of how cost and performance vary across effort levels on a single model. The per-task price went from $5.35 at low effort to $19.00 at max effort, while the score climbed from 11.5% to 30.9%. The benchmark was FrontierCode Diamond (the hardest 50 tasks), and the model was Claude Fable 5.